**Docker listens somewhere else on this machine**

On a university lab server, the administrator placed the Docker daemon's socket at a nonstandard path. A graduate student starts self-hosted Claude Managed Agents there with Docker Compose to build a citation-formatting agent. Chat replies arrive, but tool calls never complete. She runs `docker compose logs sandbox` and finds that the workers exited with a message naming `CMA_DOCKER_SOCKET`.

Workers run each session's sandbox container, and a worker that can't reach the Docker daemon's socket exits with that message. The variable it names is also the fix. She sets it in `.env` to the socket path that her daemon uses:

```text
CMA_DOCKER_SOCKET=<path to the daemon's socket>
```

Then she applies the change from the terminal reserved for `docker compose`:

```bash
docker compose up -d
```